Grace is writing error handling for a tool that edits her organization's bot identities. Her code logs only the HTTP status, so a failure shows up as a bare "403" and the on-call engineer has nothing more to search for.

The Claude API's Update Service Account endpoint (`POST /v1/organizations/service_accounts/{service_account_id}`) can return the general HTTP errors that any method may return, and it also lists a specific error code: `sandbox_egress_restricted`, sent with HTTP status 403. The code appears in the response body as the value of `error.details.error_code`.

Grace should parse the body on failure and log that field next to the status, so a 403 carrying `sandbox_egress_restricted` is identified by name. Her handler should also expect a 400 when the targeted service account is archived.